**Q: Most lines of my egress check say PASS under the rule. Close enough?**

Most isn't the standard. For Claude Code runners using the self-hosted Agent Proxy (public beta), the runner egress rule passes when every line of `egress-check.sh`, run under the rule, starts with `PASS` and the script exits 0. That rule limits what runners can reach, and the script tests it.

When the line for a kernel setting, or for a path that should be blocked, prints `FAIL`, check the matching setting in your egress rule. Remove or change whatever lets a request through.

One exception applies: if a cloud control covers metadata, a `cloud credentials` line can print `FAIL`, and you check instead that no credentials or token come back.